**Our MCP server hosts skills plus some unrelated file trees. If we turn on directory reading, can we support it for only a few skill folders? And is it off limits for the non-skill trees?**

The first part is no, and the second is your choice. Under SEP-2640, the MCP Skills Extension (Final, created 2026-04-23), a server that declares `directoryRead` MUST support `resources/directory/read` for every directory within the skill namespaces it serves as individual files. That includes skill roots and each subdirectory, so you cannot cover only a chosen few.

The method itself is not tied to skills. Your server MAY also answer it for any other directory resource it serves (any resource with `mimeType` `inode/directory`), under any URI scheme, not only `skill://`.